Sofia is designing the core data types for a library that other teams will build on, and she wants a second opinion on whether those types protect themselves from invalid states. Type Design Analyzer, an agent in the PR Review Toolkit plugin from the Claude plugin marketplace, is aimed at exactly that part of a review. It evaluates type invariants, meaning the rules a type should always keep true, and encapsulation quality, meaning how well a type keeps its internals contained. It is one of six agents in the plugin, and type design is its single focus. Since the toolkit's agents activate based on the user's requests, Sofia can ask for a review of her types when her pull request is ready.